**New to this. Could someone paste a complete curl command for listing the work items in my environment on the Claude API?**

This request calls the beta List Work Items endpoint at `api.anthropic.com`:

```bash
curl https://api.anthropic.com/v1/environments/$ENVIRONMENT_ID/work \
    -H 'anthropic-version: 2026-10-21' \
    -H 'anthropic-beta: managed-agents-2026-04-01' \
    -H "Authorization: Bearer <environment key>"
```

Set `$ENVIRONMENT_ID` to the ID of your environment and replace `<environment key>` with that environment's key. Be careful with the token: the endpoint refuses a Claude API key, so the bearer value must be the environment key. With no `limit` given, you get at most 20 items back. On Claude Platform on AWS or Claude Models on Google Cloud (Anthropic managed), the URL is different and the platform's credentials are used instead.